**Exercises: choosing a tool to inspect Claude user profile attribution**

Background: a user profile ID (`uprof_…`) ties a Claude API request to one end customer. Answer each question before reading the solution.

**1.** A developer wants to know whether a Messages API request sent yesterday through the Claude API carried an ID. What is the quickest check?

*Solution.* Open the request on the Logs page of the Claude Console. An ID that it carried is displayed as **User profile**.

**2.** The same developer looks for a Messages request from 45 days ago, a batch request and a Claude Code request. Which appear on that page?

*Solution.* None. The page reaches back 30 days and omits batch, Claude Code, Claude Agent SDK and Claude Managed Agents requests.

**3.** A product runs customer work in Claude Managed Agents sessions. Does supplying an ID attribute those sessions?

*Solution.* No. Managed Agents sessions ignore user profile IDs.

**4.** A team on Claude Models on Google Cloud (Anthropic managed) needs an aggregate figure. Which request gives it?

*Solution.* A call to the usage endpoint with `group_by[]=user_profile_id` and `limit=1000`, without `time_bucket_width`, over a short recent range such as a single day. It works there and on the Claude API. The Usage and Cost Analytics API is in beta, so the call needs a beta header.

**5.** After all pages are fetched, an illustrative report totals 8,000 `requests`, of which 400 are in the row with `user_profile_id` equal to `null`. What does that row mean?

*Solution.* It is the usage that named no user profile, here 400 of 8,000 requests, or 5 percent.